Deciding which reviews a change needs starts with knowing what changed. Checking git status identifies the changed files, `git diff --name-only` shows the modified ones, and `gh pr view` reveals whether a PR already exists. The file types then indicate which reviews apply. These are the scoping steps that `/pr-review-toolkit:review-pr`, the review command of the PR Review Toolkit plugin, instructs Claude to follow. Its agents focus on the changes, since the git diff is what they analyze by default.